**Why opt in at all?**

*Curious about the reasoning. If Managed Agents webhooks are available to use today, why is a special header required instead of them just being on?*

Being available and being part of the standard API are different stages. On the Claude API, a beta header gives you access to experimental features and new model capabilities before they become part of the standard API, so it's how you unlock something that is still at the earlier stage.

Webhooks for Claude Managed Agents are at that stage: they are in beta on every model, on both the Claude API and Claude Platform on AWS. That is why `managed-agents-2026-04-01` is listed as their required beta header, and it is the only value listed for them.